**A rule of thumb for spelling beta type names in Claude C# code**

Messages and blocks take the prefix; the request parameter classes, three option types and the helper unions do not. That pattern covers the names in the Anthropic 13.1.0 C# package for the beta Messages endpoint. It gives `BetaUserMessageParam`, `BetaMessage`, `BetaToolUseBlock` and prefixed names for every block param type. It leaves `MessageCreateParams`, `MessageCountTokensParams`, `Speed`, `Display`, `Effort`, `Tool` and `ContentBlock` bare. Blocks read from a beta reply remain `BetaContentBlock` despite the bare `ContentBlock` union. All of these live in `Anthropic.Models.Beta.Messages`.